Organization-wide rollouts of Claude can stall, and Anthropic has written up the pitfalls that cause this for revenue leaders bringing Claude to their sales teams. The same document supplies checklists to help a team get started. Both the pitfalls and the checklists appear in "Building an AI-native revenue organization," a guide Anthropic released on September 15, 2026.